Claude Code and Cowork consume more per session than chat, which is the lighter surface in Claude Enterprise. To assign and adjust spend caps consistently, an organization can classify role types as light, standard or power before rollout begins. These three categories are the consumption tiers, and the recommendation to define them ahead of rollout comes from the Claude Enterprise consumption guide.